**Finding a next step and answering repeat questions**

When the same question reaches a Claude Code champion again and again, `/champion-kit:faq` converts it into an answer that the team is able to find. When the need is to place a teammate, oneself or a whole team on a step of AI adoption and suggest what to try next, `/champion-kit:climb` does that. Both commands form the "Bring people along" group of the Champion Kit plugin.